**Q: For the thesis part of a report built with the initiating-coverage skill, I was planning to write the argument as straight text and put the charts together on a page afterward. That fits the template, doesn't it?**

It doesn't. The Equity Research Initiation Report Template in Anthropic's anthropics/financial-services repository assigns pages 3-5 to Investment Thesis & Risks and states a layout principle for them: intersperse the text with 2-3 charts. Each page should have both text and graphics. The template's wording is "Never have pages with text only or charts only." Your plan would produce both things it rules out, a run of text-only pages followed by a chart-only page, so the charts need to sit among the paragraphs.